**The "Meeting Created" message in the Zoom plugin's sample Team Chat bot**

"Meeting Created" is the `head` text of the chatbot message that the Zoom plugin's sample Team Chat bot (Anthropic's knowledge-work-plugins repository) sends after creating a meeting. The `body` array holds a `message` element, a `fields` element with key/value items for start time, duration and the meeting's `join_url`, and an `actions` element with buttons.

```javascript
await sendChatbotMessage(toJid, accountId, {
  head: { text: 'Meeting Created' },
  body: [
    { type: 'message', text: `Meeting "${topic}" created successfully!` },
    {
      type: 'fields',
      items: [
        { key: 'Start Time', value: start_time },
        { key: 'Duration', value: `${duration} minutes` },
        { key: 'Join URL', value: meetingData.join_url }
      ]
    },
    {
      type: 'actions',
      items: [
        { text: 'Join Meeting', value: `join_${meetingData.id}`, style: 'Primary' },
        { text: 'Share Link', value: `share_${meetingData.id}`, style: 'Default' }
      ]
    }
  ]
});
```